On her first day, a new developer sends a prompt in Claude Code through the company's Claude apps gateway and gets this back:

```text
API Error: 400 you aren't in a group that can use this gateway. Ask your administrator to add you to one
```

The cloud provider isn't at fault, because the gateway contacted no provider for this request. The error appears when every upstream (inference destination) in `gateway.yaml` has a `groups` list, which admits only developers in the named identity provider (IdP) groups, and the developer belongs to none of them.

Her administrator has two remedies. One is to add her, in the IdP, to a group that some upstream lists. The other is to add an upstream with no `groups` list, which is open to all developers and belongs at the end of the list. The `groups` key needs Claude Code v2.1.314 or later on every gateway replica.